An internal auditor notices that one purchasing manager's reimbursements and vendor payments look odd, and she brings it to the legal department. The attorney assigned wants a full list of what to collect before anything is overlooked.

For this kind of matter, the internal-investigation skill in Anthropic's employment-legal plugin (claude-for-legal repository) has Claude generate the financial misconduct sources checklist. It begins with the subject's expense reports for the relevant period and approval records showing who approved the expenses or transactions. Vendor and contractor records follow (contracts, invoices, payment records), along with financial system records: AP and GL entries for relevant accounts.

Email and messaging review covers the subject, approvers and counterparties. Interviews are listed for the subject, the approvers and, if accessible, counterparties or vendors. The checklist also includes audit logs of system access for relevant accounts or systems, and prior audits or reviews covering the period.